A state machine and delegate fan-out belong together in one layer of an iOS app built on the Zoom Meeting SDK, according to the Zoom plugin for Claude. The plugin's iOS architecture guide names that layer the meeting orchestration layer and lists it separately from the UIKit/SwiftUI app layer, the SDK adapter layer and the backend signature/token service. The plugin is partner-built and lives in the anthropics/knowledge-work-plugins repository.